**How to make a first call to List Review Cases on the Claude API**

List Review Cases is a beta endpoint of the Claude API. It returns review cases, which are records that Anthropic sends to an organization about flagged messages. One call covers every organization that the API key can reach, newest case first unless you change the order.

1. Get a suitable key. An Admin API key that holds the `read:compliance_review_cases` scope can call the endpoint. Export it as `ANTHROPIC_API_KEY`.

2. Send a GET request, passing the key as a bearer token and naming the API version:

```bash
curl https://api.anthropic.com/v1/compliance/review/cases \
    -H 'anthropic-version: 2026-10-21' \
    -H "Authorization: Bearer $ANTHROPIC_API_KEY"
```

The version line, `anthropic-version: 2026-10-21`, also appears in Anthropic's example calls for Claude Platform on AWS and for Google Cloud (Anthropic managed), so it carries over if you later move the script.

3. Read the outer object. A successful (200) reply has two top-level fields. `data` holds the cases on the current page, 20 of them at most unless you set `limit` (1 to 100). `next_page` holds a cursor, an opaque string that you send back as the `page` query parameter with the same filters and sort order. It is null on the last page.

4. Check where each case stands. Look inside `status`, because it is an object and not a bare string:

```json
"status": {
  "type": "open"
}
```

A type of `open` means that Anthropic is waiting for a response. A type of `closed` means that Anthropic has stopped waiting, and the object then includes a `reason`. Both kinds come back unless the request sets the `status` query parameter.